**We're on Google Cloud (Anthropic managed). For the review notices list, should I put my region in the hostname like the AWS version does?**

The Google Cloud URL is built differently. Its host is the fixed name `claude.googleapis.com`, and the variable part is your Google Cloud project, which goes in the path. The location segment in the documented URL is `global`. For List Review Notices, the beta endpoint that lists Anthropic's compliance review notices to organizations, send a GET request to:

```
https://claude.googleapis.com/v1/projects/$ANTHROPIC_GOOGLE_CLOUD_PROJECT/locations/global/claudeOrganization/invoke/v1/compliance/review/notices
```

Reading left to right, the path has `/v1/projects/` plus your project, then `/locations/global/claudeOrganization/invoke`, and finally the ordinary endpoint path `/v1/compliance/review/notices`. The `v1` segment appears twice, which is correct. `$ANTHROPIC_GOOGLE_CLOUD_PROJECT` is a shell variable that holds the project.